Two Docker commands matter to operators of self-hosted Claude Managed Agents on Docker Compose, for opposite reasons. The first reports how large each volume on the Docker host is:

```bash
docker system df -v
```

The second, `docker volume prune --all`, must never be run on that host. A live session that is between turns still has files in its `/workspace` volume, the agent's working directory, and the prune command deletes them.